**I heard Purview labels and Security center both went GA for Claude Enterprise in December 2026. Correct?**

Only one of them did. Security center left beta for Claude Enterprise organizations on December 9, 2026. Microsoft Purview sensitivity labels (MIP labels) were added to the Compliance API that same day, but in beta, for Claude Enterprise organizations.

The labels surface in these places:

- The Activity Feed shows them for files that members upload to a chat or a project.
- The file metadata endpoint and the chat messages endpoint can return them for files in chats.

For a file uploaded to a project, the Activity Feed is the place to find its label.